**Confirming changes before a plant profile is edited**

A user who reconfigures a plant's setup in the Claude for Manufacturing plugin is meant to see each change before it is made. The onboarding skill's config profile contract, `config-profile.md`, tells Claude to put the current value next to the proposed one and to alter only what the user confirms, so an unconfirmed proposal leaves the existing value in place. Claude is also told to update the date held in the `## Plant context` block, in the field named `Configured`.

```markdown
## Plant context

- **Profile version:** 2
- **Configured:** 2026-09-08
- **Company:** Example Manufacturing
```